**My Java integration test opens a Claude Managed Agents session and should remove it in teardown. Do I do that through the environment it was created with?**

No, sessions have their own delete. In the beta Managed Agents API of the Anthropic Java SDK it sits on `sessions()` and takes the session's ID:

```java
client.beta().sessions().delete(session.id());
```

The similar-looking `client.beta().environments().delete(environment.id())` is a different call on a different service, `environments()`. It targets the environment itself, and it works only if no sessions reference that environment. For a teardown that removes the session your test opened, the `sessions().delete(...)` line above is the one to use.